`displayName` in a Claude Code plugin's `.claude-plugin/plugin.json` is the label the UI shows instead of the `name` identifier. Spaces and any capitalization are allowed in it. Claude Code doesn't use it for namespacing components or for lookup. If the plugin was installed from a marketplace and its marketplace entry has its own `displayName`, the entry's value wins over the one in the manifest.

```json
{
  "name": "deploy-tools",
  "displayName": "Deploy Tools"
}
```